**Linked account** is the setting that fixes the type of a Developer API key, the secret used to call Claude, at the moment you create the key in the Claude Console. It has three outcomes. Selecting yourself produces a personal key. Selecting a service account produces a service account key. Selecting **Not linked** produces a workspace key, which is the legacy type.